**How to build a one-time plug with `createPlug`**

In the TRES Finance plugin for Claude Code, the tres-recon-gaps skill can close a reconciliation gap (calculated balance minus historical balance) with a one-time plug, created by the `createPlug` mutation. All nine arguments are required, and the skill reads back the transaction's `id`, `identifier`, `platform` and `timestamp`.

```graphql
mutation CreatePlug(
  $hash: String!
  $platform: Platform!
  $timestamp: DateTime!
  $belongsToId: ID!
  $assetId: ID!
  $assetIdentifier: String!
  $amount: Float!
  $direction: Direction!
  $thirdPartyIdentifier: String!
) {
  createPlug(
    hash: $hash
    platform: $platform
    timestamp: $timestamp
    belongsToId: $belongsToId
    assetId: $assetId
    assetIdentifier: $assetIdentifier
    amount: $amount
    direction: $direction
    thirdPartyIdentifier: $thirdPartyIdentifier
  ) {
    transaction { id identifier platform timestamp }
  }
}
```

First, compute the derived values. The size of the plug, `amount`, is `Math.abs(gap)`. Its `direction` comes from `gap > 0 ? "INFLOW" : "OUTFLOW"`. The `hash` follows the pattern `plug_<assetId>_<walletId>_<timestamp_ms>`, and `timestamp` is the current time from `new Date().toISOString()`.

Next, copy the wallet fields from the gap row. `belongsTo.id` goes into `belongsToId`, and the wallet address in `belongsTo.identifier` goes into `thirdPartyIdentifier`.

Finally, copy the asset fields. Pass the `asset.key` string as `assetId`. Pass `asset.identifier` as `assetIdentifier`, except for native assets like ETH or AVAX, which use `"native"`. The `platform` argument takes `asset.platform`, a value of the Platform enum. The skill's schema notes list `ETHEREUM`, `BASE`, `ARBITRUM`, `OPTIMISM`, `POLYGON`, `AVAX`, `AVALANCHE_P_CHAIN` and `MANTRA` among its values, and that list is not complete.